Sending a Bundle's stored instructions back unchanged isn't refused for invisible content, because identical text bypasses the visible-character and hidden-character checks. Once the text differs at all, both apply. It then needs at least one visible character unless it's empty, and it can't hold control characters, directional formatting characters, or runs of invisible characters, although tabs, line feeds, and carriage returns are allowed. In the beta Claude Tag API for Claude Enterprise organizations, text that fails either check gets `400` from Update Bundle.